**Handoff note to a QA contractor: running the Continue with Claude path**

Hi Priya,

Our changes for sign-up from the Claude connector are deployed to the test server. The feature uses signing in with Claude, which is in beta. Here is what to set up and what to report.

You need a browser that isn't logged in to our product, and a Claude account that meets two conditions: it is on the test app's **Test users** list, and its email address has no account on the test server.

1. As that Claude account, add the test server to Claude as a custom connector, then connect it.
2. When the browser lands on our authorization endpoint, append `&idp_hint=claude` to the URL and load it again. This is the parameter that Claude adds when a person chooses **Continue with Claude**. The result has this shape:

```text
https://auth.example.com/authorize?response_type=code&client_id=CLAUDE_CLIENT_ID&...&idp_hint=claude
```

3. The endpoint may redirect before you can edit anything. If so, open the browser's network panel, copy the endpoint's URL from there, add the parameter, and load it.
4. If our **Continue with Claude** page appears, click its button.
5. Sign in with the test Claude account.

In your report, confirm each of these in order: Claude's approval page appeared; after approval you saw our sign-up steps (if any apply) and then our permission screen; allowing access brought you back to Claude with the connector connected. Note separately whether our privacy policy and terms were shown before the account was created.

Please remove the custom connector when you finish.